To find recurring patterns in what customers say, or to spot where opportunities may be slipping away, a user can ask Claude questions about past customer interactions. The Claude marketplace listing that describes this use is the one for Quo, a business phone system, and the questions become possible after Quo is connected to Claude.